`sandbox_apply: Operation not permitted` is a message that appears when macOS refuses to start Claude Code's sandbox. Claude Code 2.1.333 (November 30, 2026) improved the error shown in this case so that it names the likely cause, which is another sandbox. The cause is described as likely and not as certain.